# Worked example: rolling out a launcher with the `processWrapper` key

A platform team has a rule that every workstation process starts through `/opt/corp/launcher`, which enters a sandbox and injects credentials. Developers use Claude Code on macOS and Linux, including Remote Control and agent teams. The team wants Claude Code to run that launcher, with the Claude Code command as arguments, whenever it starts a process from its own binary.

**Choosing the form.** The team pushes settings as individual keys through remote managed settings, so it uses the top-level `processWrapper` key, which carries the same value as the `CLAUDE_CODE_PROCESS_WRAPPER` variable:

```json
{
  "processWrapper": "/opt/corp/launcher",
  "disableDeepLinkRegistration": "disable"
}
```

The team also checks for the variable on its machines, because `CLAUDE_CODE_PROCESS_WRAPPER` takes precedence when both are set.

**Setting the version floor.** Claude Code v2.1.210 becomes the minimum. The key requires it, and so does launcher coverage of Remote Control's session processes and of the split-pane teammates that agent teams start in tmux or iTerm2. Those panes are interactive, yet they qualify because Claude Code's binary starts them.

**Announcing the dialog.** A `processWrapper` value delivered through remote managed settings is listed on the security approval dialog with the other settings that run administrator-supplied executables. The rollout notice mentions this.

**Handling deep links.** A `claude-cli://` link opens its session in a new terminal, and the launcher isn't involved. The second key in the file prevents that for new hires, provided that it arrives before they first run Claude Code. Existing developers whose handler is already registered can still open sessions from links, since the setting doesn't unregister it. The team lists them as an open gap.